**Q: Does `excludeDynamicSections` in the Agent SDK throw away Claude's auto memory instructions? Should I just leave it on everywhere?**

Nothing is thrown away, but there is a tradeoff. When you enable `excludeDynamicSections` (`exclude_dynamic_sections` in Python) on the Claude Agent SDK's `claude_code` preset, the text taken out of the system prompt still reaches Claude in a user message. That text is at least the location of the auto memory directory, and often the entire auto memory section. An instruction in a user message carries marginally less weight than the same words in the system prompt, so Claude may follow its auto memory guidance less consistently. Enable the option when reusing the prompt cache across sessions matters more to you than that consistency.